**How does Enterprise Frontier Safeguards relate to HIPAA? I figured a signed BAA covers every Claude feature.**

It doesn't cover this one. Enterprise Frontier Safeguards (EFS), the beta Zero Data Retention offering for Claude's most capable models, is not a HIPAA-eligible service, and it sits outside your Business Associate Agreement (BAA). Never send protected health information (PHI) to a workspace that uses EFS. The restriction also affects who gets in. On Claude Platform, accepting the terms grants EFS access only to organizations that don't process PHI. Holding a BAA with Anthropic leaves that rule exactly as it is, so the BAA neither covers EFS traffic nor opens access for an organization that processes PHI.